Amara leads a platform team at a logistics company with dozens of repositories. She has been messaging each squad to paste the company's engineering conventions into their own Claude Code instructions, and several squads have forgotten or removed them.

The managed policy CLAUDE.md fits her need. CLAUDE.md is the guidance file Claude Code loads at launch, and managed policy is its org-level location, controlled by the platform team. Individual users cannot exclude it, so org policy is always in play. It loads together with the user, project and local files, and all four stack.

Amara puts the organization-wide conventions there once. She keeps one limit in mind: CLAUDE.md is guidance rather than enforced configuration. A rule that must never be broken, such as "never push to main," belongs in a pre-tool-use hook, which can block the action.